TAMKO Building Products is a roofing manufacturer that, at the time Anthropic published its customer story about the company, had been making asphalt roofing shingles for 82 years. Most of those shingles go on homes. The company is headquartered in Galena, Kansas, and operates plants across the country. Its Chairman and CEO, David Humphreys, spoke with Anthropic for an interview labeled "Voice of the CEO," in which he described how TAMKO applies AI and Claude to its biggest manufacturing problems.